An esports tournament organizer is about to let one privileged job manage the rest of its Claude access from code. A reviewer spots that the privileged job and the everyday bracket-recap jobs would share a single identity-provider registration.

Sharing it would freeze that registration for automation. In Workload Identity Federation (WIF), the registration is a federation issuer (`fdis_...`), and federation rules bind an issuer to a service account under an `oauth_scope`. Once an issuer backs a rule scoped to anything other than `workspace:developer` or `workspace:inference`, such as `org:admin` or `workspace:manage_tunnels`, an OAuth caller of the Claude Admin API cannot update it.

The suggested layout is a dedicated issuer for the bootstrap rule, meaning the one that lets the privileged job manage the federation configuration. The recap jobs' workspace-scoped rules use a different issuer, which stays updatable with `POST /v1/organizations/federation_issuers/{issuer_id}`.